**Q: Before I estimate the work: what does a merchant-side backend in anthropics/commerce-agents have to implement?**

You implement `MerchantBackend` from `merchant_agent/backend.py`, which has 16 abstract methods split evenly into two halves.

Eight are reads: three for performance, two for the catalog, two for inventory and order health, and one for pricing.

The other eight cover the change lifecycle: five `stage_*` methods, plus `get_pending_changes`, `apply_change` and `discard_change`.

Three more methods ship with defaults and are outside that count of 16: `execute_analysis_query`, `get_analysis_schema` and `get_merchant_context`. This class is the only way the merchant agent reaches the deployment's systems.